**How many webhook event types cover environments and memory stores in Managed Agents?**

*I'm sketching a handler and want to know how many cases to expect.*

Seven were added on July 22, 2026: four in the `environment.*` family and three in the `memory_store.*` family. With them, webhooks for Claude Managed Agents covered the lifecycle of both resources, so an application could react when an environment or a memory store changed state and drop any loop that polled for those changes.

For the handler, branching first on the `environment.` or `memory_store.` prefix gives a natural structure. The individual event names appear under Supported event types for webhooks, in the Environment events and Memory store events tabs.